Dana, the IT generalist at an architecture firm, has Claude live in Slack and three tools that colleagues want it to reach. Her instinct is to paste in her own keys and be done by lunch.

Claude Tag (Claude in Slack, on Team and Enterprise plans) works in tools with its own account, set up after launch in four sub-steps:

1. Create an email address for Claude Tag.
2. Invite it to each tool like a new hire, scoped to only what it needs.
3. Create an API key as Claude Tag in each tool.
4. On the Claude Tag page, under `Claude’s access`, select the `Claude’s connectors` tab, which lists Claude Tag's connections, and add each key.

Dana should finish one tool end to end before starting the next. She should also be ready before saving, because a service's first key is on in every channel once it's saved.